**Q: My startup hook installs a few skills. I assumed I'd need to start a new session before they show up. Is that right for the TypeScript Agent SDK?**

A new session isn't needed. Have your `SessionStart` hook return `reloadSkills: true` in its `hookSpecificOutput`. The skill and command directories are then re-scanned once the `SessionStart` hooks complete, which makes the skills your hook installed available in that same session.

```typescript
return {
  hookSpecificOutput: {
    hookEventName: "SessionStart",
    reloadSkills: true,
  },
};
```

Besides `reloadSkills`, a `SessionStart` hook in the TypeScript Agent SDK can return `additionalContext`, `initialUserMessage` and `sessionTitle` as strings, and `watchPaths` as an array of strings. All of them are optional.